**Four fixed income and rates commands compared**

The LSEG Financial Analytics Plugin, a partner-built plugin in Anthropic's anthropics/financial-services repository, has several slash commands for bonds and interest rates. Four of them are compared below, each beside the skill that holds the matching domain knowledge.

| Command | Object of analysis | Included in the analysis | Skill |
|---|---|---|---|
| `/analyze-bond-rv` | Bond relative value | Spread decomposition, scenario stress testing | `bond-relative-value` |
| `/analyze-bond-basis` | Bond futures basis | CTD identification, implied repo rate | `bond-futures-basis` |
| `/review-fi-portfolio` | A fixed income portfolio | Pricing, cashflows, scenario analysis | `fixed-income-portfolio` |
| `/analyze-swap-curve` | The swap curve | Government and inflation overlays for curve trade ideas | `swap-curve-strategy` |

The two commands with "bond" in their names answer different questions. Relative value work draws on spread frameworks, on G-spread, Z-spread and OAS (option-adjusted spread), and on rich-cheap analysis, all of which `bond-relative-value` covers. Basis work concerns futures, and `bond-futures-basis` covers CTD (cheapest-to-deliver) mechanics, basis calculation, implied repo and delivery options.

Scenarios appear in both `/analyze-bond-rv` and `/review-fi-portfolio`, but the second command applies them to a portfolio. Its skill, `fixed-income-portfolio`, adds portfolio analytics, key rate duration, cashflow analysis and scenario testing.

`/analyze-swap-curve` takes a curve as its subject. The `swap-curve-strategy` skill supplies knowledge of swap curve construction, curve trades and real rate analysis.